Elena writes the back-office app for a catering company. The agent can ask her code to place supplier orders, and her handler places the order the moment a request arrives, even when the head chef was supposed to approve it first.

Her handler needs two paths. In Claude Managed Agents (beta, header `managed-agents-2026-04-01`), a custom tool is run by the API client, and each call arrives as an `agent.custom_tool_use` event carrying the server's decision in `evaluated_permission`.

On allow, the client runs the tool and sends `user.custom_tool_result`.

On ask, the order of steps matters. The client first answers with `user.tool_confirmation` naming the event id. Only if it allowed the call does it run the tool and send `user.custom_tool_result` for the same id. Elena's app therefore shows the chef the order, sends the confirmation, and then contacts the supplier. On deny, the third outcome, the client does not run the tool.